**I'm porting a long-running agent to Claude Sonnet 5. As I understand it, you have to force check-ins on a fixed schedule or users hear nothing until the end. Should I keep that logic?**

Try taking it out. Claude Sonnet 5 keeps the user informed throughout long agentic traces, meaning long runs of steps and tool calls, and its updates are regular and of higher quality. Scaffolding that forces interim status messages is therefore worth testing without. A typical line to remove is:

```text
After every 3 tool calls, summarize progress
```

Run the agent without it and read what Claude Sonnet 5 reports on its own. Should the length or content miss what your users need, describe the updates you want in the prompt and include examples.